**Q: Am I right that `slide_text.py` in Anthropic's `pptx` skill pulls out speaker notes too, and can read template files?**

Yes on both counts. In the `pptx` skill from the anthropics/skills repository, this command prints a deck's content as markdown:

```
python scripts/slide_text.py deck.pptx
```

The output includes every slide's title, text, tables, chart data, picture alt text and speaker notes. Each slide gets one block, placed under a `<!-- Slide number: N -->` marker. The script also reads `.potx` template files.

One limit applies to charts: for scatter and bubble charts, the script reports the series names only, so the data points of those two chart types will not appear in the markdown.